**`breaks[].unit_price` set to null**

`breaks[].unit_price` is the per-unit price at one quantity break of a supplier bid in Anthropic's claude-for-manufacturing supplier-bid contract. When it is null, the `supplier-quote-request` comparison cell reads "not quoted per unit", with the supplier's wording from `as_quoted` beside it. The bid is not ranked at that break, and the price never appears as 0. The contract's worked example has such a break:

```yaml
breaks:
  - quantity: 200
    uom: each
    unit_price: null
    as_quoted: "$410 for 200"
```